# Briefing for Mod Authors: Claude Code 2.1.299

Mods extend Claude Code, Anthropic's agentic coding tool, through hooks, `$` methods and interface elements such as `Text` and `Box`. Version 2.1.299 changed the following for the people who write them.

**Styling.** A mod's `Text` gained four props: `size`, `weight`, `mono` and `tabular`. Its `Box` gained named spacing steps that run from `xs` to `xl`. The `bold` prop is deprecated, and `weight` is its replacement.

**Hook inputs.** The `skill.prompt` hook now receives four more pieces of information about the skill: its frontmatter, its source, its plugin name and its file path. The `session.append` hook gained a `queue` door, through which a mod can make the transcript's queue records differ from the prompt as it was sent.

**APIs for mods installed by managed settings.** Two additions are for mods that were installed this way. `$.prompt.media` allows a `prompt.submit` hook to read the bytes of an image or document attached to the prompt. `$.session.identity()` reports how the session is signed in, and it also gives the organization and email when the managed `forceLoginOrgUUID` lists that organization.

**Nesting limit.** Plugin hooks and workflow scripts now refuse values they hand back that nest deeper than 28,000 levels, and the error names the limit. Workflow scripts previously allowed 100,000 levels, so a script that returned a value nested between those two depths is now refused.